**Where should my Android app start up the Zoom Contact Center SDK? I was going to do it in each Activity that opens a chat.**

Do it once for the whole app. The Android SDK lifecycle guide for Zoom Contact Center, which ships in the partner-built Zoom plugin in Anthropic's knowledge-work-plugins GitHub repository, puts initialization in `Application.onCreate` and says to initialize there a single time. The guide lists one more startup step, and it is optional: setting or updating the context user name before a channel is launched. A channel here means chat, ZVA, video or scheduled callback. Startup is therefore a single initialization in `Application.onCreate`, plus a user name on the context if your app wants one in place before launch.